`onMeetingStatusChanged(MeetingStatus status, int iResult)` is where the Zoom plugin's meeting-bots guide handles unexpected disconnection of a Meeting SDK bot. The plugin is partner-built and sits in the anthropics/knowledge-work-plugins repository. When the status is `MEETING_STATUS_ENDED` or `MEETING_STATUS_FAILED`, the handler runs cleanup. Reconnecting is optional and depends on a `shouldReconnect` flag.

```cpp
void onMeetingStatusChanged(MeetingStatus status, int iResult) {
    if (status == MEETING_STATUS_ENDED || status == MEETING_STATUS_FAILED) {
        cleanup();
        if (shouldReconnect) {
            scheduleReconnect();
        }
    }
}
```